**Got a 403 validating an external key. What specific error codes can this endpoint throw?**

The Validate External Key endpoint in the Claude API's beta organization API lists one endpoint-specific error code, `sandbox_egress_restricted`, which comes with HTTP status 403. To see whether that is what you received, read `error.details.error_code` in the response body. The endpoint can also return the general HTTP errors that any Claude API method can return, so check the code in the body before assuming a cause. These error responses differ from a failed validation result, which can arrive with HTTP 200 and reports `status: "failure"` when the encrypt/decrypt roundtrip against your KMS (key management service) key fails or times out.